To add a new AI voice agent from chat, an assistant has the tool `create_agent`; to remove one, it has `delete_agent`; and to update a filtered group of agents together, it has `batch_update_agents_by_filter`. These three tools work on agents that make and take phone calls. They are among the tools shown on the Claude marketplace listing for the Synthflow connector, which says that destructive actions such as deletions are clearly marked and confirmed.